**I set block-on-failure on my `Stop` hook, the callback threw, and nothing was blocked. Bug?**

That's the expected behavior. Four Claude Agent SDK hook events ignore the option: `Stop`, `SubagentStop`, `TaskCompleted` and `TeammateIdle`. On these, the action goes ahead even when the callback fails.

The option is a matcher setting, written `onFailure: "block"` in TypeScript (Agent SDK v0.3.317 or later) and `on_failure="block"` in Python (Agent SDK v0.2.177 or later). It turns a failed callback, such as one that throws or returns output that fails validation, into a blocked action. It does that on an event like `PreToolUse`, which runs before a tool call, but adding it to a matcher for any of those four events changes nothing.